**Can I simplify my idle handler to a bare `break loop`?**

*I'm tidying a Claude Managed Agents client in TypeScript. The `if` inside `session.status_idle` looks like clutter to me.*

Keep the condition. A session reports `session.status_idle` both when its turn has ended and when it is waiting on your client. The stop reason separates the two cases, and `requires_action` marks the waiting one:

```typescript
case "session.status_idle":
  if (event.stop_reason.type !== "requires_action") {
    break loop;
  }
  break;
```

Here `loop` is the label on the `for await` statement that reads the event stream. On `requires_action`, the plain `break` leaves only the `switch`, so streaming continues. An unconditional `break loop` would quit at that moment and abandon a session that still expects something from you. Any other stop reason ends the loop.